**How do I turn on context editing? Is it GA?**

Context editing on the Claude API is in beta, and you enable it by sending the beta header `context-management-2025-06-27` with your requests. The feature clears selected content from conversation history, and the beta supports tool result clearing and thinking block clearing. In the Python SDK, the header value goes in the `betas` list on `client.beta.messages.create`:

```python
response = client.beta.messages.create(
    model="claude-opus-5-6",
    max_tokens=4096,
    messages=[{"role": "user", "content": "Search for recent developments in AI"}],
    tools=[{"type": "web_search_20250305", "name": "web_search"}],
    betas=["context-management-2025-06-27"],
    context_management={"edits": [{"type": "clear_tool_uses_20250919"}]},
)
```

This request turns on tool result clearing by naming only the strategy type, so its other configuration options keep their default values.